**A missing Artifacts row in Claude Code's `/config`**

Claude Code leaves the **Artifacts** row out of `/config` while something besides the user's own settings, for example a project settings file, holds the Artifact tool off. Switching the row on would have no effect in that state. The Artifact tool publishes session output as a private web page on claude.ai. When the row is visible and the user turns it off, Claude Code records the choice in the user settings, which usually makes manual editing unnecessary. The key it writes is `enableArtifact`.